A summary that ran out of output room, a history too full to fit the summarization prompt, and a call that ended without writing any text all leave the Claude API's on-demand compaction (beta `compact-2026-09-04`) with no `compaction` block to return. The three are told apart by `stop_reason`. Truncation reports `max_tokens`, the overfull history reports `model_context_window_exceeded`, and the textless ending reports `end_turn`. Two further values are possible on a blockless response, `refusal` and `tool_use`.